**Q: I've been reading the auth notes in the build-mcp-server skill. What they say about CIMD and DCR comes from the November 2025 MCP spec, right?**

Right. In Anthropic's mcp-server-dev plugin, the `build-mcp-server` skill's `auth.md` reference bases its statements on the status of CIMD and DCR on the MCP spec dated 2025-11-25. CIMD and DCR are the auth flows that the plugin's reference files cover.

The skill's `versions.md` file, which collects claims that depend on a particular version, lists this one as "MCP spec 2025-11-25 CIMD/DCR status" and points to lines 20, 24 and 41 of `auth.md`. The entry was last verified in 2026-03, and it is among the items to check first whenever the skill is updated.